**`teammateMode`: `"iterm2"`**

`"iterm2"` is a `teammateMode` value that makes Claude Code agent teams (experimental) use iTerm2's own panes for teammates, the sessions that the lead directs. It is the fix when panes don't open in your iTerm2 window: set it, then restart. The value carries a restriction, since teammates then start only when you run Claude Code in iTerm2 with the `it2` CLI set up.

```json
{
  "teammateMode": "iterm2"
}
```